The manifest is plainly among the files being sent, yet the upload behaves as though it were missing. A developer at a solar installer is posting a quote-drafting add-on for Claude as separate files, using a low-code tool that labels each attachment with its short name.

The labels are the cause. In the Plugins API for Claude Enterprise organizations, `POST /v1/organizations/plugins` accepts one multipart part per file, and each part's file name sets where that file sits inside the plugin. The manifest must therefore be sent as `.claude-plugin/plugin.json`. Sent as just `plugin.json`, it is not found. A skill file likewise needs its whole path, such as `skills/account-research/SKILL.md`.

If the tool offers no way to set a file's path, the alternative is to upload the plugin as a single `.zip` or `.plugin` archive in `files[]`. Either route needs the `write:plugins` scope.